Reusing an MCP server's schema for a tool with `strict: true`, or annotating fields through Zod's `.meta()` or Pydantic's `json_schema_extra`, can carry extra keywords into a Claude API request. The SDKs do not remove them from strict tools or raw schemas. On Claude Sonnet 5.6 and Claude Opus 5.6, structured outputs answer with a 400 if one of those keywords lies outside JSON Schema. This property would be rejected by both models because of its custom `x-order`, and OpenAPI's `nullable` fails the same way:

```json
{"type": "string", "x-order": 1}
```